**Q: New to Claude Security here. How would it know that our service is only reachable internally? And who decides how serious a finding is?**

You tell it on the project's Resources tab. There you can edit the threat model, which is where a project keeps details such as how the code is deployed, who can reach it and which risks you've accepted. You can also add documents there, such as architecture docs. Claude uses these to decide what to flag and how to rate it.

Claude assigns the severity, rating each finding against the project's threat model. Your team can edit and correct that threat model, which is how you influence the ratings. Claude Security is in beta for Enterprise plans.